A department chair has colleagues who are worried or angry about AI and no place for them to say so. Syracuse University, in Anthropic's case study of its Claude rollout, used two formats to bring faculty along. It launched voluntary AI workshops, which regularly draw 200 to 500 participants per session. It also created Communities of Practice, open forums where faculty and staff discuss concerns ranging from academic integrity to mental health. One faculty member who had called AI "ruining education" later wrote that she was excited about the future, and Chief Digital Officer Jeff Rubin thought it was because she was heard. His reasoning for the effort was that people are so focused on students that they forget "we've got to educate the educators."